**Webhooks and a self-hosted server's workers**

Webhooks aren't sent by a self-hosted Claude Managed Agents server. A worker design that waits for a webhook before it starts therefore has no trigger and doesn't work with such a server. This is the exception to an otherwise shared model. Workers for a self-hosted server run as they do for self-hosted sandboxes, with identical `ant beta:worker` commands in the `ant` CLI and with SDK workers, which are workers built on the official SDK.